**Q: Can my PHP middleware see the options a call was made with? Also, my existing callable has a third parameter for a logger. Will that clash?**

Yes to both. The Anthropic PHP SDK hands every middleware a third argument after the request and `$next`: an `Anthropic\RequestOptions` object that combines the client's options with those of the individual call. To read something like `fallbackState`, add an optional parameter:

```php
public function handle(RequestInterface $request, \Closure $next, ?RequestOptions $options = null): ResponseInterface
```

Don't modify the object. One instance is shared by all middleware and by each retry of that request.

Your logger callable needs rewriting. The SDK supplies the third argument on every call, so that parameter would receive the request options instead of your logger.